**Zscaler shop here. Can it see Claude prompts?**

Yes. Through its integration with the Claude Compliance API, Zscaler provides deep visibility and granular control over every Claude prompt created by an enterprise user. Administrators can use Zscaler Data Security and DLP (data loss prevention) workflows on organizational data and activity logs extracted from Claude.

Check which product you use first. The Compliance API includes conversation content for Claude Enterprise, but prompts and model responses are not available through it for Claude Platform, where it provides activity feed events. For Claude Enterprise, have the Primary Owner enable the Compliance API, create an access key, and follow the Zscaler setup guide.